To see how much a user attached to one turn in Claude for Excel, PowerPoint, Word, or Outlook, read the summary on the turn's root span, `agent.query`, in your OpenTelemetry collector. The combined size in bytes is `file.upload.total_bytes`, and the number of files is `file.upload.count`. That number is split three ways: files whose MIME type matches `image/*` fall under `file.upload.image_count`, documents under `file.upload.document_count`, and the remainder under `file.upload.other_count`. Each attached file also produces a separate `file.upload` span with its own trace ID.